# Briefing: Spy Brands research from claude.ai

**Subject.** Spy Brands is QuickDesign's competitor ad library. This briefing covers what the quickdesign skill, in the anthropics/claude-plugins-community repository, says about reaching the library through QuickDesign's remote MCP (Model Context Protocol) server.

**When it applies.** A user who asks about brand research and isn't running a terminal is one of the cases in which the skill tells Claude to suggest the MCP path.

**What the user authorizes.** While connecting, the user sees an OAuth consent screen with an Allow or Deny choice. It lists the requested scopes as "Search Spy Brands library, view ads, look up models / costs, list your designs".

**The search tool.** `quickdesign_spy_search_brands` looks up brands in the library by name at a cost of 0. Matching is diacritic-insensitive, meaning that accent marks do not affect it, and it is prefix/suffix-tolerant. Among all the tools in the skill's MCP table, it alone has no "(Phase 2)" label.

**The other five Spy Brands tools.** Each is listed at a cost of 0, and each is labelled "(Phase 2)".

- `quickdesign_spy_get_brand` returns a single brand by id.
- `quickdesign_spy_get_brand_ads` lists the ads of one brand.
- `quickdesign_spy_best_ads` gives the top performing ads across the library.
- `quickdesign_spy_trending_ads` provides the trending feed.
- `quickdesign_spy_add_brand` registers a new brand on demand.